**Can I look up a Claude model's supported thinking types in code?**

*Our service routes across several Claude models, and we maintain a hardcoded table of which `thinking.type` values each one takes. Is there something we can query?*

Yes, the Models API reports it. Read this field for the model in question:

```text
capabilities.thinking.types
```

It shows which thinking type values that model accepts. Thinking is the reasoning that Claude does before answering, and support for its types differs by model. A model with only extended thinking, which is deprecated, returns the 400 error `adaptive thinking is not supported on this model` if you request adaptive thinking. Checking the field before you build the request tells you which values to send.